**The broadest IPv4 range is `/8`, so a thief with our allowlist write credential can't open things up much, can they?**

They can. A credential that can replace a Claude organization's IP allowlist through the Admin API (beta) can widen the list to admit every IPv4 address. It can also do the opposite and block every system that the allowlist covers except its own, which in a Claude Console organization includes your production API traffic.

Having the allowlist off doesn't remove the risk. In that state a stolen credential can change the list from any address, and the altered list applies when someone turns the allowlist on. Review the ranges before turning it on.